The portfolio skill in Anthropic's claude-for-legal ip-legal plugin distinguishes two kinds of US patent. For utility patents, it says maintenance fees are due 3.5, 7.5 and 11.5 years from grant, with a 6-month grace window with surcharge; after that, revival by petition may be possible if the lapse was unintentional. For design patents, it says there are no maintenance fees and the term is 15 years from grant for applications filed on or after May 13, 2015, or 14 years if filed earlier. Computed dates should be confirmed against the registry before paying.